For months, a furniture retailer's shopping assistant has run out of the Default Workspace. The developer now wants to bring the company's own encryption key and assumes she can apply it right where everything already lives.

Customer-managed encryption keys (CMEK) on Claude Platform on AWS don't allow that choice. The workspace that receives the key can't be the Default Workspace, and it must have no key attached yet.

An existing workspace without a key qualifies if it isn't the default one, but a new workspace is ideal. The reason is that existing data stays under Anthropic's key, so attaching a customer key doesn't move older data under it. Her best path is to create a new workspace for the shopping assistant and attach the AWS KMS key there.